**`server: "microsoft365"`**

Setting `server` to `microsoft365` in a `managedMcpServers` entry turns on the bundled Microsoft 365 connector in Claude Desktop on 3P (third-party). It is set instead of a transport. Two more fields are required: `tenantId`, the organization's Microsoft Entra directory (tenant) ID, and `clientId`, the OAuth app client ID. The in-app configuration window labels this option **Microsoft 365**.

```json
{
  "name": "m365",
  "server": "microsoft365",
  "tenantId": "<entra-tenant-id>",
  "clientId": "<oauth-app-client-id>"
}
```